**Q: What happens in the S&P Global earnings preview if one peer's price history starts later than everyone else's?**

The Date Consistency Rule of the earnings-preview-single skill, in the S&P Global plugin of the anthropics/financial-services repository, covers this case. Comparative stock returns (YTD, 1-year, 30-day and 90-day) must use exactly the same start and end dates for all tickers. Once all price data is in `prices.csv`, Claude identifies the first trading date that appears in every ticker's data and uses it as the common base date. If one ticker's data starts later, the first overlapping date applies to all calculations. The skill forbids mismatches such as measuring the subject from Feb 19 and peers from Feb 28. The appendix states the common base date for every return calculation.